A general counsel at a software company installs a legal assistant for her product team and expects it to read straight from the firm's document system and the regulatory news service her department already pays for. Nothing connects on its own, and she wonders whether the install is broken.

It is not. In the Product Counsel plugin (product-legal) in Anthropic's claude-for-legal GitHub repository, some features refer to external integrations, meaning systems outside the plugin: document management, launch trackers, eDiscovery, case management and regulatory feeds. The plugin does not bundle these. They have to come from her own environment, in the form of an MCP server for the system in question. To see which ones her environment has, she can run:

```
/product-legal:cold-start-interview --check-integrations
```